**Metadata for ongoing work in the MCP Tasks extension**

Work running asynchronously on a Model Context Protocol server is described by five required fields: a stable `taskId`, a `status`, the ISO 8601 timestamps `createdAt` and `lastUpdatedAt`, and `ttlMs`. Two more, `statusMessage` and `pollIntervalMs`, may be omitted. The status takes one of five values:

```typescript
status: "working" | "input_required" | "completed" | "cancelled" | "failed";
```

Together these fields form the `Task` interface in SEP-2663 (created 2026-04-27). That proposal is Final and does not reflect later protocol changes, which the current specification covers.